# Worked example: picking up an old Cowork task on a Team plan

Priya works at a company on a Claude Team plan. Her organization has turned on **Chat and Cowork unified**, which gives her the unified Claude experience: chat and Claude Cowork now share one conversation. She wants to continue a Cowork task named "Supplier comparison" that she ran before the change.

She types the name into search and gets only a few chats that mention suppliers. The result is expected. In the unified experience, search looks through chats and new conversations, and older Cowork tasks fall outside it.

Next she opens **Recents** (claude.ai/chats), where chats and Cowork tasks appear together, and spots "Supplier comparison" by name. Her colleague Tomás has the new look on his account, so he can find his own older tasks in **Library**. Priya's task opens as it did before, and she asks Claude to extend the comparison with two more suppliers.

Afterward she asks Claude a one-sentence question about a shipping term. She wonders whether such a small exchange counts against her plan. It does: all activity with Claude, brief or long, goes toward the plan's usage limits.

Later that week Dana, who manages the organization, wants to know how the team is using Claude. Two tools serve her. Usage analytics, offered on Team and Enterprise plans, shows usage across the organization's members. Monitoring is the route for exporting Cowork activity. Dana opens usage analytics for the member-wide picture and turns to monitoring when she needs the export.